One shared client object handles everything in an Active Directory attack-path mapper, and it points at a Microsoft Foundry deployment hosted on Anthropic. The developer intends to reuse it for a new feature: giving a customer a link to connect their Anthropic organization.

That won't work. The link is a Verification Portal enrollment link, created for a user profile, the record that identifies an end customer's traffic. The call that creates it, `POST /v1/user_profiles/{id}/action_urls`, is not available on Microsoft Foundry.

For a Microsoft Foundry deployment hosted on Anthropic, the link has to be created from the Claude API organization that created the user profile. The developer finds out which organization that was and makes the call from there, with the profile's ID in the path and `action.type` set to `enroll_end_user` in the body.